**Keeping the published proposal pages in step**

Yuki, a technical writer, edited a proposal file in the modelcontextprotocol/modelcontextprotocol repository and began copying the same changes by hand into the documentation folder.

The Model Context Protocol (MCP) repository has scripts for this. Specification Enhancement Proposals (SEPs) are kept as files in `seps/`, and two commands handle their rendered pages:

```
npm run generate:seps
npm run check:seps
```

The first command renders the SEP files into `docs/seps/`. The second verifies that the rendered pages are current. Yuki edits the file in `seps/`, runs the generate command, and then runs the check to confirm that the pages match.

To see what a completed proposal looks like, she can read SEP-2567, a Final Standards Track SEP that serves as a worked example.